**Q: My app generates its own video frames, and I'd like them to show up in a Zoom Video SDK session as if they came from a camera. Is there a Windows example for that?**

A: Yes, VSDK_sendRawVideo sends custom video as a virtual camera. According to the samples guide in the Zoom plugin for Claude, it implements the `IZoomVideoSDKVideoSource` interface and sends frames with `sendVideoFrame()`. It also demonstrates how to create YUV frames and how to control the frame rate. The guide lists it among the raw data injection samples, with YUV420 frames as input and a virtual camera as output. It is step four of the recommended learning path, after VSDK_getRawAudio and before VSDK_sendRawAudio.